**My call to list Managed Agents events gets headers back and then just sits there. Which client setting should I tune?**

Client configuration is the wrong place to look. In Claude Managed Agents, the paginated endpoint `GET /v1/sessions/{id}/events` is supposed to return immediately, so a hang after the headers most likely has one of two causes.

First, you may be calling `GET /v1/sessions/{id}/events/stream` by mistake. That is the long-lived Server-Sent Events endpoint, kept alive by heartbeats, so check your URL for the `/stream` suffix. Second, the server may have stalled. If the paginated path really is the one hanging, report it instead of adjusting your client's settings.